**When MCP Core Maintainers and Lead Maintainers act**

Core Maintainers of the Model Context Protocol (MCP) project, its project-wide technical leaders, act in three cases: on escalation, on cross-cutting questions, and where a process requires them. Specification changes and Maintainer approval are examples of such processes. Lead Maintainers, who hold the founding role, have a narrower trigger. They act only on contested governance decisions or when the Core Maintainers cannot reach a decision.